A first-time founder has started building on Claude and is unsure how much to lean on Anthropic's people, or what will set her product apart. Anton Osika, co-founder and CEO of Lovable, a platform for building software through conversation, speaks to both questions on Anthropic's Problem Solvers page.

On what sets a product apart, his working thesis is that trust is the most underrated advantage in AI, and that gaining it requires craft, care and obsession. On working with Anthropic, he said: "My advice to founders working with Anthropic would be to dig into a partnership, ask for help, and spend time with the team. These are humans who really care." The advice comes down to three actions: dig into the partnership, ask for help, and spend time with the team.